Tool use system prompt token counts on the Claude API are given per model, and each count assumes that the request provides at least one tool. This prompt is the one the API adds automatically to enable tool use. When a request provides no `tools`, a tool choice of `none` uses 0 additional system prompt tokens, so the per-model figure does not apply in that case.